**Review checklist for code that calls the Zoom Marketplace API**

This checklist relies on `marketplace-apps.md`, the Marketplace endpoint inventory in the partner-built Zoom plugin of Anthropic's knowledge-work-plugins GitHub repository.

- **Is the base URL right?** It should be `https://api.zoom.us/v2`.
- **Where did the paths come from?** The inventory mirrors Zoom's official API Hub OpenAPI document at https://developers.zoom.us/api-hub/marketplace/methods/endpoints.json and is the file intended for discovering endpoints. The REST API skill's `examples/` folder shows orchestration patterns and is not the canonical source of path names, so compare any path copied from an example against the inventory.
- **Does secret rotation use POST?** The operation `RotateClientSecret` is `POST /marketplace/apps/{appId}/rotate_client_secret`, written with underscores.
- **Is the pre-approval path cased correctly?** An app's pre-approval setting is updated by `POST /marketplace/apps/{appId}/preApprove`, with a capital A.
- **Does each call to `/marketplace/apps/{appId}/requests` use the intended method?** POST adds app allow requests for users, PATCH changes the app's request status, and GET reads the app's user requests.
- **Are the event subscription calls on the right path?** On `/marketplace/app/event_subscription`, POST creates a subscription (`createEventSubscription`), GET fetches a user or account subscription (`getUserEventSubscriptions`), and DELETE unsubscribes an app event subscription (`unSubscribeEventSubscription`).
- **Is the identifier present where it is needed?** Subscribing (`subscribeEventSubscription`, PATCH) and deleting (`deleteEventSubscription`, DELETE) both go to `/marketplace/app/event_subscription/{eventSubscriptionId}`.